# Forum thread: "How do I let Claude see my app's error page?"

**Question.** I monitor a staging site with the Anthropic TypeScript SDK and a tool made with the beta `betaZodTool` helper. When the site renders an error page, I want Claude to look at the picture. Do I throw the screenshot?

**Accepted answer.** Return it. The Claude API rejects an error result containing anything other than a string or text blocks, so a thrown error cannot carry an image. Keep `ToolError`, the class that reports a tool failure to the model, for problems that words can describe. Note that it is imported from `resources/beta/messages` and not from the Zod helper module.

```typescript
import { betaZodTool } from "@anthropic-ai/sdk/helpers/beta/zod";
import { ToolError } from "@anthropic-ai/sdk/resources/beta/messages";
import { z } from "zod";

const screenshotTool = betaZodTool({
  name: "take_screenshot",
  inputSchema: z.object({ url: z.string() }),
  description: "Take a screenshot of a webpage",
  run: async (input) => {
    if (!isValidUrl(input.url)) {
      throw new ToolError(`Invalid URL: ${input.url}`);
    }
    const result = await takeScreenshot(input.url);
    if (result.error) {
      throw new ToolError(`Failed to load page: ${result.error}`);
    }
    return [
      {
        type: "image",
        source: { type: "base64", data: result.screenshot, media_type: "image/png" }
      }
    ];
  }
});
```

`isValidUrl` and `takeScreenshot` are functions that you supply. A malformed URL or a page that never loads produces a string error. A page that loads and displays a failure reaches the `return`, so the base64 PNG of the broken page travels the same path as a healthy one.

**Follow-up from the asker.** Does `run` have to return a string on success?

**Reply.** No. The async `run` above returns an array with one `image` block, whose `source` gives the type, data and `media_type`.